# How to add a tenant administrator in Claude for Government

A tenant administrator is a person with access to every page of the Claude for Government tenant admin portal. An existing tenant administrator can add another one from the Admins page without any action from Anthropic. The steps depend on whether the person already has an account.

## The person has an active account

1. Go to the **Add admin** section and begin typing the person's name or email address.
2. Select the person from the results.
3. Click **Grant admin** and confirm.

The results draw on everyone in your tenant who has an active account, so the person's current role does not matter. Access is granted at once, and the tenant admin view is there when they next load the portal.

## The person has no account yet

This route is available only until single sign-on is connected, and the address must be at a verified domain.

1. Find **Not in the search? Add by email address**.
2. Enter the person's address.
3. Click **Add tenant admin**.
4. Ask the new administrator to request an emailed sign-in link.

## What other administrators see

Changes to the list are announced by email. Tenant administrators receive a message whenever one of them adds or removes an administrator, so your colleagues will hear about the grant. The same group is also emailed when directory sync changes a tenant administrator's or Primary Owner's address, or switches a tenant administrator's account off or on.